**`disabled` and `between_tools` in `capabilities.thinking.types`**

`disabled` and `between_tools` are the two entries of `capabilities.thinking.types` in the Claude Models API that concern thinking turned off. Each is false exactly when a request sending that type gets a 400 from the model. `disabled` is true on a model that does not support thinking. A true value does not guarantee acceptance: a request that sends either type can still be rejected for another reason, such as an effort level that the model does not allow with thinking off.